"Where do I even put this? My instructions are just a string." A junior developer on a language-school scheduling bot has been told to mark the instruction text itself for reuse and cannot find a place for the marker.

The two Claude API prompt caching patterns write `system` differently in the TypeScript SDK. The automatic pattern keeps `system` as a plain string and puts `cache_control` at the top level. The manual pattern turns `system` into an array of `{ type: "text", text, cache_control }` blocks, which gives the marker a block to sit on.

```typescript
// Automatic (recommended)
await client.messages.create({
  model: "claude-opus-5-6",
  max_tokens: 16000,
  cache_control: { type: "ephemeral" },
  system: schoolPolicies,
  messages: [{ role: "user", content: "Can I move my lesson?" }],
});

// Manual
await client.messages.create({
  model: "claude-opus-5-6",
  max_tokens: 16000,
  system: [
    { type: "text", text: schoolPolicies, cache_control: { type: "ephemeral" } },
  ],
  messages: [{ role: "user", content: "Can I move my lesson?" }],
});
```

To mark the text directly, he converts the string to the array form.